**Does Claude need to know our business to write SQL?**

*I figured SQL generation is purely technical: schema in, query out. A colleague wants to add a paragraph about how the company uses the data, which sounds like padding to me.*

Your colleague's idea matches advice in the Claude Cookbook guide "Text to SQL with Claude" (September 23, 2024). The guide lists business context among the kinds of information, beyond the database schema, that can help Claude generate better queries. It suggests describing how the data is used in your organization, the common types of analyses performed, or the important business metrics derived from the data. If people ask questions using a metric's name, for example, the prompt can state how that metric is derived. Business context sits alongside data samples, column statistics, data quality notes and data catalog information in the guide's suggestions.